**Which account a matched bill posts against in the ERP**

A bill closed against a blockchain transaction needs a general ledger account in the connected ERP (Xero, QuickBooks Online or NetSuite), such as "Crypto Wallet – ETH" or "Cash and cash equivalents". TRES exposes that account on `ErpBill.depositAccount` or `ErpInvoice.depositAccount`, typed as `IntegrationAccountQuery { id name type value }`, with a foreign key against `schema_integrationaccount`. A wallet or internal account on the TRES side is the wrong kind of value here. The TRES Finance plugin's `tres-invoice-bill-matching` skill for Claude Code says this ERP integration account is what the `matchApAr` mutation expects as `depositAccountId`.